A recipe blogger named Tomás wants Claude to write photo captions in his house format. A colleague told him to show Claude a sample, but he is unsure whether one is enough or whether he should paste in five, and he has heard two different names for the approach.

Both names describe adding sample input/output pairs to a prompt for Claude, and they differ by count and purpose. One-shot prompting gives Claude a single example to establish the pattern. Multi-shot prompting gives Claude multiple examples to cover different scenarios.

If every caption follows the same shape, Tomás can go one-shot: a single photo description paired with the caption he wants. If his posts range across desserts, drinks and step-by-step process shots that each need different treatment, he goes multi-shot and includes a pair for each scenario.